# Decision guide: which `plugin.json` field takes which link?

A Claude Code plugin's manifest, `plugin.json`, has three places for a URL: `homepage`, `repository` and `author.url`. The plugin-dev plugin's manifest reference assigns each a different job.

**Is the link to documentation?** Use `homepage`, a URL string. It should point to the plugin's documentation site, project homepage, detailed usage guide or installation instructions, as in `"https://docs.example.com/plugins/my-plugin"`.

**Is the link to source code?** Use `repository`, not `homepage`. A plain URL string works:

```json
{
  "repository": "https://github.com/user/plugin-name"
}
```

The detailed alternative is an object with `type`, `url` and `directory`:

```json
{
  "repository": {
    "type": "git",
    "url": "https://github.com/user/plugin-name.git",
    "directory": "packages/plugin-name"
  }
}
```

**Is the link to a personal website?** Put it in `author.url` and keep it out of `homepage`. The `author` field is an object in which `name` is required while `email` and `url` are optional:

```json
{
  "author": {
    "name": "Jane Developer",
    "email": "jane@example.com",
    "url": "https://janedeveloper.com"
  }
}
```

The same details can instead be written as one string, `"Jane Developer <jane@example.com> (https://janedeveloper.com)"`. In either form, `author` serves credit and attribution, contact for support or questions, marketplace display and community recognition.

**Is the link to an issue tracker?** The reference says `homepage` is not for that and directs authors to include the tracker in the documentation.